**`did not build the certificate file`**

`did not build the certificate file` appears in a `[runner:warn]` log line on a Claude Code self-hosted runner (v2.1.283 or later) where `GIT_SSL_CAINFO` is set. It means the runner couldn't create the per-session certificate file used to check Anthropic-managed git, and the line gives the reason. Git then uses your `GIT_SSL_CAINFO` file as it is for Anthropic-managed git. Fix what the line names. Self-hosted environments are in public beta on Team and Enterprise plans.